Server-managed settings are one of two places where an organization that delivers them sets Claude Desktop's SSH keys. The admin sets `sshConfigs`, `sshHostAllowlist` and `disableDesktopLocalSessions` in the server-managed settings and also in Claude Code's managed settings on each computer. The duplication matters most for `sshHostAllowlist`, the list of approved SSH hosts. If that list exists only in server-managed settings, Desktop can allow any host while it doesn't have the organization's settings. This guidance is for users signed in to Desktop with a Claude account.